# Worked example: an unattended, capped siege run

A researcher with an API key has written a problem out in full in `problem.md` and wants Anthropic's math-proof plugin for Claude Code to work on it without supervision. She chooses `/math-proof:siege`, the skill in which a judge sub-agent sets questions for worker sub-agents over many rounds.

The basic unattended command takes the problem from a file, and `solo` works likewise:

```
claude -p "/math-proof:siege problem.md" --model claude-opus-5-5 --effort high \
  --dangerously-skip-permissions
```

**Where to run it.** The siege judge executes model-written Python through Claude Code's shell tool on the machine in use. The plugin's README therefore says to use `--dangerously-skip-permissions` only in a disposable container or VM, as a non-root user, and otherwise to approve the commands by hand. She starts a disposable container under a non-root account.

**Limiting the spend.** A siege means dozens of sub-agent runs, and well over a hundred if all fourteen rounds run. Since she has an API key, she can append `--max-budget-usd <amount>`; the run stops when that much has been spent, and repeating the command resumes it. A subscriber would check `/usage` before starting.

**Adding options.** Options are placed ahead of the problem. `DIR=path` selects a different run folder, and `siege` accepts settings such as `MAX_ROUNDS=8`, with the full list in its SKILL.md. Her final command, with a path and an amount to fill in, has this shape:

```
claude -p "/math-proof:siege DIR=path MAX_ROUNDS=8 problem.md" --model claude-opus-5-5 --effort high \
  --dangerously-skip-permissions --max-budget-usd <amount>
```

**Adjusting a sub-agent.** To alter one sub-agent's thinking effort, she copies its file from the plugin's `agents/` folder into `~/.claude/agents/`, edits the `effort:` line and leaves `name:` untouched. Her copy takes precedence over the plugin's file.